**One refusal retry feature, seven spellings**

Services written in several languages can each retry Claude refusals on another model, but a search for a single class name won't find every use. Java calls the component an interceptor, `BetaRefusalFallbackInterceptor`, and C# calls it a handler, `BetaRefusalFallbackHandler`. The others say middleware: `BetaRefusalFallbackMiddleware` in Python, `betaRefusalFallbackMiddleware()` in TypeScript, `betafallback.BetaRefusalFallbackMiddleware()` in Go, `RefusalFallbackMiddleware` in PHP and `Anthropic::BetaRefusalFallbackMiddleware` in Ruby. All seven implement the Claude SDKs' client-side refusal fallback, which is in beta.